**`missing_scope` for `read:analytics` (403)**

`missing_scope` for `read:analytics` is a 403 error that can appear when reading tenant-wide usage and estimated cost through the Analytics API in Claude for Government. The fix is a new tenant usage key (beta). In the tenant admin portal, go to **Settings > Admin API keys**, select **Usage and cost reports** under **This key can read**, enter a name, and click **Create key**. Copy the key before clicking **Done**, because the full value is shown only once.